**New workers keep arriving in the same namespace**

A garden-planning app on EKS keeps adding workers to its `inference` namespace, each with its own Kubernetes service account. The developer is tired of granting Claude API access one worker at a time and asks whether a single entry can cover them all.

It can, with a condition. Workload Identity Federation (WIF) exchanges a pod's token for an Anthropic token when a federation rule matches it. A trailing `*` makes the rule's `subject_prefix` a prefix match:

```json
"subject_prefix": "system:serviceaccount:inference:*"
```

This value accepts any Kubernetes service account in `inference` and maps it to the rule's target, a single Anthropic service account. Use it only if every service account in that namespace should map to that same Anthropic service account. If even one should not, keep exact values such as `system:serviceaccount:inference:inference-worker`, and be as specific as the workload allows.